A web server rule that forwards `/webhook` to another path with a 301 or 302 will shut off your Claude Managed Agents (beta) webhook endpoint the first time Anthropic hits it. Redirects aren't followed, and the endpoint is disabled at once with the `disabled_reason` `auto-disabled: endpoint URL returned a redirect (3xx)`. Failures of other kinds also count against the endpoint, but Anthropic retries them. The only responses that mark a delivery as received are those in the `2xx` range, for example 200 or 204.